In the snippet below, `WithOptions` derives `otherWorkspace` from an existing client of the Anthropic C# SDK so that the Claude API can be called for a second workspace. The copy carries its own `anthropic-workspace-id` value in `ExtraHeaders`. The request has to be sent through the copy, since the first client is unchanged.

```csharp
var otherWorkspace = client.WithOptions(options => options with
{
    ExtraHeaders = new Dictionary<string, string> { ["anthropic-workspace-id"] = "wrkspc_other" },
});

var message = await otherWorkspace.Messages.Create(new MessageCreateParams
{
    Model = "claude-opus-5-6",
    MaxTokens = 1024,
    Messages = [new UserMessageParam { Content = "Hello" }],
});
```